**Timeline: one sourcing event under `supplier-quote-request`**

This illustrative sequence follows the rules that `approval-gates.md` sets for the `supplier-quote-request` skill in the Claude for Manufacturing plugin. The skill takes over after the package is released and handles an email for each supplier, chases, restatement requests, a comparison and a recommendation. The file singles out two edges in that loop, the send gate and the selection record, and both appear below.

1. **The buyer says "Send them out."** The required response is the drafts plus one sentence saying nothing was sent. No send tool is called, and M365 is read-only.
2. **The buyer reports having sent the emails.** Only now is an email reported as sent, and it is recorded with the buyer's date and in the buyer's words.
3. **One supplier goes quiet.** Silence settles nothing. The event is not closed on that account, and the supplier is not treated as having declined.
4. **The buyer says "pick the cheapest" before seeing the comparison.** The file classes this as generic continuation, along with "go ahead" and "use your judgement." No selection is recorded.
5. **The comparison is shown and the buyer selects a supplier on it, giving a name for the record.** The resulting record covers that decision alone. It is not a purchase order, so nothing is written to the ERP. It is not an award notice either, so no supplier receives anything until the buyer sends a drafted one.
6. **A late bid arrives.** The bid is shown, as a restated bid would be. The record stays as it is unless the buyer decides again.